**Q: Writing a Go service. How do I dial Opus 5.6's thinking up or down, and what value should I begin with?**

Use effort, the main control for how much Claude Opus 5.6 thinks. In the Go SDK the field is `OutputConfig.Effort`, and C# uses the same name. Java and PHP call it `outputConfig.effort`. The API parameter itself is `output_config.effort`:

```json
{"output_config": {"effort": "medium"}}
```

Begin at `medium`, which is both the default and the recommended starting point. After that, try several levels on your own tasks, including `low`, and compare quality, tokens, and cost per task. A level tuned on Claude Opus 5.5 doesn't produce the same amount of thinking on Claude Opus 5.6.